**Recognizing a task handle in an MCP response**

A client that supports the Model Context Protocol (MCP) Tasks extension and sends `tools/call`, or another supported request, needs to tell a task handle from a standard result. The marker is `resultType: "task"`. A response with that marker supplies the `taskId` to poll with, a starting status, a TTL and a suggested interval between polls, and by the time it is sent the task has already been durably created. In MCP Tasks this response type is named `CreateTaskResult`.